Structured outputs, the Claude feature that makes a response follow a JSON schema sent with the request, have "qualified" eligibility for zero data retention (ZDR). Prompts and Claude's outputs are not stored. The JSON schema alone is cached, for up to 24 hours since it was last used. Restrictions apply to Covered Models.